Content-carrying system messages, meaning `role: "system"` entries in the `messages` array of the Claude Messages API that hold `text`, `tool_addition`, or `tool_removal` blocks, are barred from the first position. The feature exists on select Claude models for instructions that arise partway through a conversation, so something must already precede such a message. Guidance meant to apply from the very start has its own home: the top-level `system` field, which sits ahead of every message.